**Is there a Claude plugin for job hunting? Someone mentioned one called Parcel, and I assumed Anthropic built it.**

There is a plugin called Parcel, and its stated purpose is to organize your job search. The assumption about who built it is mistaken, though. The Claude marketplace listing names Simon Ho as the maker of Parcel. Anthropic's name does appear on the listing, in the form of an "Anthropic verified" label, which may be where the mix-up came from. Parcel is Simon Ho's plugin, it is listed among the plugins in the Claude marketplace, and it is marked "Anthropic verified".